**The "still open somewhere else" notice in Claude Code for VS Code**

The "still open somewhere else" notice in Claude Code's VS Code extension was extended in version 2.1.307, released October 21, 2026. In addition to what it covered before, it began to cover a Claude process left over from an extension restart. A leftover process of that kind usually ends on its own within about 10 minutes.